# `match.path_patterns` in Create Bundle Domain

`match.path_patterns` is an optional array of RE2 regular expressions in a Create Bundle Domain request, the beta Claude API call that adds a network rule to a Claude Tag Bundle. The expressions select the URL paths that the rule covers, and each one can match anywhere in the path. Its default is null, which covers every path.

```json
{
  "action": {"type": "allow"},
  "match": {
    "hosts": ["example.com"],
    "path_patterns": ["^/docs(/|$)"]
  }
}
```

The `^` anchor ties this pattern to the start of the path.